**Is every 429 from the Compliance API a sign of too many requests? Our dashboard counts them all as quota breaches.**

One kind is not. On a very large session, the local session messages endpoint might return the 429 known as "Server busy reading large transcripts." It is not a rate limit and not a limit on your organization; it comes from no request budget at all.

Local sessions are the ones that run on users' machines, and only their messages endpoint returns this response:

```text
GET /v1/compliance/apps/sessions/local/{session_id}/messages
```

A dashboard that labels every 429 on that path as exhaustion of the shared 600-requests-per-minute budget can therefore overcount.